A meeting prep document may be read by people who never saw the conversation that produced it, and a financial advisor may screen-share parts of it. For those two reasons the file should be in client-friendly language and carry the advisor's voice or none, with no "I", "me" or "my" standing for Claude anywhere, including the talking points and including a file the client never sees. Only the closing message in chat is exempt, since it is not part of the file. These instructions belong to `/pre-meeting`, a skill in Claude for Financial Advisors, a plugin from Anthropic.